In a Claude Managed Agents multiagent roster (beta), where a coordinator agent works with a set of member agents, `inference_geo` must be consistent across the whole group. Two arrangements are valid: the coordinator and every roster member are all pinned to the same geo, or none of them has a pin. A mix of different geos, or of pinned and unpinned agents, does not satisfy the rule.